**Can I pass "PST" and a six-field cron string with seconds when I schedule a Claude Managed Agents deployment?**

Neither matches what a scheduled deployment expects. In this beta feature, `schedule.expression` is standard POSIX cron with five fields in the order `minute hour day-of-month month day-of-week`, and minute-level granularity is the maximum. `schedule.timezone` takes an IANA identifier, so Pacific time is written `"America/Los_Angeles"`. This schedule fires at 7:30 AM Pacific every Monday:

```json
"schedule": {
  "type": "cron",
  "expression": "30 7 * * 1",
  "timezone": "America/Los_Angeles"
}
```

After creating the deployment, check `schedule.upcoming_runs_at` in the response. It lists the next fire times and confirms that the expression parsed the way you intended.